**Cross-session messaging over Remote Control**

Cross-session messaging is a Claude Code feature for passing messages between your sessions, and it can use the Remote Control connection. Remote Control normally links a session on your machine to claude.ai/code or the Claude app so you can continue it from another device. With cross-session messaging, that same connection also carries messages between your own Claude Code sessions running on different machines.